**Zoom Scribe batch mode and AWS credentials**

Batch mode in Zoom Scribe commonly injects AWS credentials into request payloads, according to the Scribe samples validation in the Zoom plugin for Claude. The official zoom/scribe-quickstart sample uses AWS credentials injected through the environment. The plugin's reference lists this among the sample's caveats and cautions that production pipelines may prefer pre-signed URLs or short-lived STS credentials only.